**When a subagent's `model` field has no effect**

A Claude Code subagent defined with `model: opus` may run on another model, with Claude also unable to supply one at launch. Both symptoms appear when the environment variable `CLAUDE_CODE_SUBAGENT_MODEL_FORCE` is on (Claude Code v2.1.257 or later). The forcing isn't total. Forks keep using the model of their parent conversation, and so does any skill that runs in a subagent with `model: inherit`.